**Worked example: three turns of a cached chat on Claude Sonnet 5.6**

A chat application calls the Claude Messages API with automatic prompt caching, meaning a top-level `cache_control` field, and resends the full history on every turn. Assume the prompt is long enough to meet the minimum token threshold and each request arrives within the cache lifetime.

**Request 1** holds System, User(1), Asst(1) and User(2). The breakpoint, which marks the end of the cached prefix, lands on User(2), and everything is written to cache.

**Request 2** adds Asst(2) and User(3). System through User(2) is read from cache, and the two new blocks are written.

**Request 3** adds Asst(3) and User(4). System through User(3) is now read, and only the latest pair is written. The application never edited a marker, because the breakpoint follows the last cacheable block.

Now price those tokens. Claude Sonnet 5.6 has a base input price of $2 per million tokens. Automatic caching defaults to a 5-minute time to live (TTL), and such writes cost 1.25 times base, or $2.50. Sending `{ "cache_control": { "type": "ephemeral", "ttl": "1h" } }` extends the lifetime to an hour and raises writes to 2 times base, or $4.

Reads on Claude Sonnet 5.6 use a 0.05x multiplier, giving $0.10. Claude Sonnet 5.5, Opus 5.6 and Opus 5.5 use the same multiplier. Do not carry it to other models: Claude Fable 5.2, Mythos 5.2, Fable 5.1 and Mythos 5.1 read at 0.025x, and the rest use the standard 0.1x. Claude Sonnet 5, at the same $2 base, reads at $0.20.